**How do I check whether my Claude Code session has the charting feature?**

*Someone told me Claude Code can draw charts now. Where do I look to see if mine can?*

Charts come from a built-in mod named `cc-plugin-easel`. A mod is a plugin that changes how Claude Code looks and behaves, and some of Claude Code's own features ship as mods. At the Claude Code prompt, run:

```
/plugin
```

Go to the **Built-in** tab and search for `cc-plugin-easel`. On versions before Claude Code v2.1.333, search the **Installed** tab instead. A match means your session has the mod, which gives Claude a tool for drawing charts. With no match, check the mod's requirements, such as your sign-in, your Claude Code version, and your platform.